A developer of a bookkeeping assistant is about to create the Azure key that will protect its Claude data. Her vault is on the Standard tier, and she is unsure which kind of key to pick.

For customer-managed encryption keys (CMEK) with Azure Key Vault, Anthropic strongly recommends a hardware-protected 256-bit AES key for every new key. Three types are supported:

| Key type | `--kty` value | Size | Vault tier |
| --- | --- | --- | --- |
| AES, hardware-protected | `oct-HSM` | 256-bit | Premium |
| RSA, hardware-protected | `RSA-HSM` | 3072-bit or larger | Premium |
| RSA, software-protected | `RSA` | 3072-bit or larger | Standard or Premium |

A Standard vault supports only software-protected RSA keys. To follow the recommendation, she needs a Premium vault and `--kty oct-HSM --size 256`. If she stays on Standard, her choice is `--kty RSA` at 3072 bits or more.